**Q: During an outage drill we considered failing over to whichever Claude Platform workspace is healthy. If a customer who doesn't have Enterprise Frontier Safeguards lands in the EFS workspace for ten minutes, is that fine?**

No, leave that failover path out. When a workspace has Enterprise Frontier Safeguards (EFS) on, EFS applies to every request sent through it, whichever customer the request belongs to. Your platform's bucket also holds the safety data for that workspace. The rule for a customer without EFS is to never use the workspace with EFS on, and it carries no exception for short periods. Their requests should carry their unmarked user profile's ID and go through your workspace without EFS.